**Q: We gate shell commands in Claude Code with a `PreToolUse` hook, so I figure it sees everything `/ship` does. True?**

No. Tool hooks such as `PreToolUse`, and auto mode's check, don't run for `/ship`'s own commit and push. During a watch (Claude's ongoing work on the pull request after `/ship` or `/steward`), they also don't apply to the `gh`, `glab`, and `git` commands that Claude Code runs itself outside the sandbox, for example to read the pull request.

Your hook can still change what happens in VS Code and the Desktop app. There, `/ship` can skip the commit and push if your organization or the repository has a `PreToolUse` or `PermissionRequest` hook on shell commands.